A technical writer is preparing onboarding notes for new Android developers at a firm that embeds Zoom meetings in its app. She has found a short guide and wants to know which parts of the documentation it was checked against, including whether errors were among them.

That guide is the Meeting SDK Android Guide in the partner-built Zoom plugin for Claude (GitHub repository anthropics/knowledge-work-plugins). Its validation snapshot, the record of the material it was checked against, says that the crawled documentation paths included these:

- `get-started`
- `integrate`
- `start-join-mtg-webinar`
- `default-ui`
- `custom-ui`
- `resource/error-codes`

Error codes were therefore part of the crawl, through `resource/error-codes`. Both interface options appear too, as `default-ui` and `custom-ui`. The guide says the crawl "includes" these paths, so she should not describe the six as a complete list.